It is Friday afternoon, and Hiro, a field sales rep who spent the week travelling, has recorded none of his customer meetings. The pipeline review is on Monday, and going through five days of calendar entries by hand looks like a lost weekend.

Claude in Chrome (all paid plans) logs calls for a single day or for a backlog, and it can process multiple days of external meetings at once. Hiro logs into Google Calendar and Salesforce in Chrome and extends the usual call-logging request:

```
I've fallen behind on logging. Can you do this for all my external meetings from the past week? I'll review everything before our Monday pipeline meeting.
```

Claude matches attendees to Salesforce contacts and drafts the activity logs. Hiro adds his notes on each call and reviews everything before the records are created.